**Resumable Messages checklist: five things to save at a pause**

Resumable Messages (beta header `resumption-2026-10-08`) allow a paused Claude turn to be continued later, provided that the application has stored what the next request needs:

1. The request itself.
2. The complete blocks returned so far.
3. The most recent `container` ID, when a response returned one.
4. The last resumption token, which is valid for 24 hours before it expires.
5. Any incomplete text.

The first four make the resume possible. The fifth is a safeguard for the case where the turn must be continued without a token.